Five lifecycle stages form the timeline in a dossier that a financial advisor can have built for a single household, with the family's present position marked on it. The same client-ready document holds a relationship tree, and that tree includes beneficiaries whom the advisor has not met. This Client Journey is produced by client-journey, a skill in the Zocks Advisor Intelligence plugin for Claude that depends on the Zocks MCP connection.